**Comparison: CMEK readiness on Claude Platform and on Claude Enterprise**

Two products can use a customer-managed encryption key (CMEK) held in AWS KMS: Claude Platform and Claude Enterprise. The outline is the same for both. Someone creates the key in AWS, Anthropic receives access through the key policy, and the key is then put to use in Claude. The preparation overlaps only in part.

Three conditions are shared. The organization has CMEK turned on, its Compliance API is on, and it has Anthropic's approval for Access Transparency.

The differences are these:

| | Claude Platform | Claude Enterprise |
|---|---|---|
| Role needed in Claude | Organization Admin | Owner or Primary Owner |
| Extra preparation | A workspace that retains data | Knowing which features turn off or change |

The workspace requirement on Claude Platform comes with a recommendation to use a new workspace. Data that a workspace already holds stays under Anthropic's key, so an older workspace would keep its earlier data outside the customer's key. On Claude Enterprise the concern is behavior: some features switch off or work differently under CMEK, and the organization should learn which ones before it begins.

One group falls outside this comparison. If **Account managed by AWS** appears in the Claude Console sidebar, the organization uses the separate CMEK setup for Claude Platform on AWS.

For guided help with the AWS KMS setup, Claude Code accepts this prompt:

```text
/claude-api help me configure a customer-managed encryption key with AWS KMS
```